A cheese importer's inventory agents call an in-house stock-lookup tool server that was written to turn away any header it doesn't recognize. The company exports traces from its agent server and plans to move from 0.18.0 to 0.20.0.

One more header has to go on the tool server's allowed list. When a self-hosted Claude Managed Agents 0.20.0 server exports traces, it forwards the caller's `tracestate` header along with `traceparent`. Any MCP server or model gateway that rejects unknown headers must therefore allow `tracestate`.

For the importer, the stock-lookup tool is such an MCP server, so the developer adds `tracestate` to it while 0.18.0 is still running. If a strict model gateway also stands between the server and the inference provider, it needs the same change. The forwarding is tied to trace export, so the step applies to deployments that export traces.